Some enterprise AI systems built on Zoom need dependable automation underneath and an AI layer that adapts on top. The partner-built Zoom plugin for Claude divides that work in two: core system actions go through Zoom's APIs, and curated tools and context for the AI are exposed through MCP. Whenever a user wants stable automation together with AI-driven interactions, the plugin's `zoom-general` routing skill favors combining two skills, written as `zoom-rest-api + zoom-mcp`.